To tell the Claude API which skill's versions to return, a request puts that skill's unique identifier directly in the URL of `GET /v1/skills/{skill_id}/versions` (List Skill Versions). The value is a string, and the slot it fills is the path parameter called `skill_id`. Client code should avoid depending on a fixed length or pattern for this identifier, because both may change over time.